**Q: My instinct is that it's better to talk to a lawyer before the termination meeting than to wait and see whether a claim shows up. Does Anthropic's termination-review skill take the same view?**

Yes, and it says so directly. The termination-review skill in the employment-legal plugin (claude-for-legal repository) tells non-lawyer users: "Employment is one of the practice areas where a short consult before the termination meeting consistently outvalues a post-termination claim defense." This is the skill's own assertion. It closes the message shown at the consequential-action gate, the check that applies when the user's Role is Non-lawyer, and it comes right after the advice to find a legal professional through a regulator's referral service.